Column details and links between tables are both recorded in domain reference files for Anthropic's Data Analyst plugin. Columns go in a grid whose last cell can flag a gotcha, add context or mark the column nullable:

```markdown
| Column | Type | Description | Notes |
|---|---|---|---|
| **[column_1]** | [TYPE] | [DESCRIPTION] | [GOTCHA_OR_CONTEXT] |
| **[column_3]** | [TYPE] | [DESCRIPTION] | Nullable |
```

Joins on a join key, parent-child links via a foreign key, and nested/struct fields where applicable are listed below the grid. This is the per-table format in the data-context-extractor skill's domain template.